**`revealToken` and `rotateToken` (Anthropic TypeScript SDK, beta Tunnels)**

`client.beta.tunnels.revealToken` reveals a tunnel's token through POST /v1/tunnels/{tunnel_id}/reveal_token. `client.beta.tunnels.rotateToken` rotates that token through POST /v1/tunnels/{tunnel_id}/rotate_token. Each beta method takes the tunnel ID followed by a request parameters object, written `{ ...params }`, and each returns a `BetaTunnelToken` rather than the `BetaTunnel` type that `client.beta.tunnels.retrieve` returns.

```ts
client.beta.tunnels.revealToken(tunnelID, { ...params }) // -> BetaTunnelToken
client.beta.tunnels.rotateToken(tunnelID, { ...params }) // -> BetaTunnelToken
```